In a hurry, Ravi added a package to his Claude Code plugin's `package.json` by hand and published without regenerating the lockfile. The plugin loads for users, but the parts that need packages don't work.

Claude Code's automatic dependency install uses frozen resolution: it installs exactly the versions the lockfile pins, and it skips the install when `package.json` and the lockfile don't list the same dependencies. Ravi needs to bring the lockfile back in line with `package.json` before releasing again.

Two `package.json` settings also block the install, each for its own lockfile type. A plugin that sets npm `overrides` gets no install from an npm lockfile (`npm-shrinkwrap.json` or `package-lock.json`). A plugin that sets Bun `patchedDependencies` gets no install from `bun.lock`.